**Reference: the 22 tools of the CoinMarketCap plugin for Claude**

The CoinMarketCap entry in the Claude marketplace lists 22 tools. The groups below sort them by the wording of their names so that the list is easier to learn.

*Quotes, information, metrics and search (seven tools).* Five of these names begin with `get_`: `get_crypto_quotes_latest`, `get_crypto_info`, `get_crypto_metrics`, `get_global_metrics_latest` and `get_global_crypto_derivatives_metrics`. The other two begin with `search_`: `search_cryptos` and `search_crypto_info`.

*Technical analysis, news, narratives and events (six tools).* Two names end in `technical_analysis`, namely `get_crypto_technical_analysis` and `get_crypto_marketcap_technical_analysis`. The remaining four are `get_crypto_latest_news`, `trending_crypto_narratives`, `get_upcoming_macro_events` and `us_equity_upcoming_event_calendar`.

*Overviews, deep analysis and attribution (seven tools).* Three names end in `deep_analysis`: `btc_deep_analysis`, `altcoin_deep_analysis` and `majors_deep_analysis`. Two end in `price_move_attribution`: `btc_price_move_attribution` and `altcoin_price_move_attribution`. The group is completed by `daily_market_overview` and `perp_contract_analysis`.

*Skills (two tools).* The CoinMarketCap plugin's list also contains `find_skill` and `execute_skill`, the only two names that include the word "skill".

A few names are easy to confuse. The tool `get_crypto_info` is distinct from `search_crypto_info`, and `get_crypto_metrics` is distinct from `get_global_metrics_latest`. Both the BTC and altcoin prefixes appear twice, once with `deep_analysis` and once with `price_move_attribution`, while the `majors_` prefix appears only in `majors_deep_analysis`.